When more than 75% of a company's modeled enterprise value comes from terminal value, the discounted cash flow model may be leaning too heavily on its terminal assumptions. A share under 40% prompts the opposite question, namely whether those assumptions are too conservative. The expected band lies at 50-70%. These thresholds make up the terminal value sanity check in DCF Model Builder, the `dcf-model` skill that ships in the model-builder plugin of Anthropic's anthropics/financial-services repository.